**Compliance aside, I just need to pick a proxy mode for our Claude Enterprise MCP tunnel. Our forward proxy decrypts TLS today. Is it all-or-nothing?**

No, you choose between two setups. The first exempts the tunnel client (`tunnel-client`) from interception, so the forward proxy leaves its connections to `elm.relay.anthropic.com` and `maple.relay.anthropic.com` uninspected. The second inspects all connections, the tunnel client's included.

Weigh the security cost before choosing the second. A forward proxy that inspects everything can read both tokens, the connect token and the setup token, and it can send requests of its own to your MCP servers. Full inspection also obliges the proxy to handle the tunnel client's WebSocket traffic correctly. Either way, a shared group of settings applies, such as keeping the `Authorization` header out of the proxy's logs.